"What's the least I have to write to start exporting traces?" asks a developer who is trying the Anthropic Terraform provider for the first time.

The `anthropic_beta_telemetry_destination` resource, which manages an OpenTelemetry destination, has only two required arguments: `endpoint_url` for the collector's address and `workspaces` for the workspaces it covers. A minimal configuration, with an example URL, looks like this:

```terraform
resource "anthropic_beta_telemetry_destination" "example_beta_telemetry_destination" {
  endpoint_url = "https://gateway.example.com"
  workspaces   = { all = {} }
}
```

He can add the rest later. The optional arguments are `betas`, `display_name`, `headers_wo`, `headers_wo_version` and `traces`. The `display_name` is a human-readable name of 1 to 255 characters. Leaving out `traces` is allowed, and in that case every trace setting takes its default.